A Java developer at a home appliance manufacturer wants Claude kept out of anything under `/internal/` and drafts a rule that contains only that path, with no site named. The Claude Tag API, a beta for Claude Enterprise organizations, needs the site too: in a domain entry's `match` object, `hosts` is required for block entries as well as allow entries.

The path is the optional part. `path_patterns` holds RE2 regular expressions, and it defaults to every path for both kinds of entry when a new entry omits it. Sending it as `null` matches every path too. The corrected rule names both:

```json
{
  "match": {"hosts": ["support.example.com"], "path_patterns": ["^/internal/"]},
  "action": {"type": "block"}
}
```

In the Java SDK the field is spelled `pathPatterns`, as it is in PHP, while C# and Go use `PathPatterns`.